**Q: Every time I want a cost figure from AGRI I end up exporting a file. Can I just ask Claude instead?**

You can, using the agri-mcp.tcit.cl connector from the Claude marketplace. Its listing says the connector runs the operational reports of AGRI, the cloud farm-management platform. Six reports are named: salary, product consumption, phytosanitary, cash flow, paddock performance and cost per kilo. Because the connector runs these reports, the answer comes from live data instead of an export. The listing's own example question is "what did this paddock cost per kilo this season?" The connector requires an AGRI account and acts with the connected user's permissions.